**Q: We use fast mode on Claude Opus 5 and planned to upgrade to Claude Opus 5.6, but our platform doesn't have fast mode for it. What are our choices?**

You have two, and they're the same whether you start from Claude Opus 5 or Claude Opus 5.5. The first is to use Claude Opus 5.5 for those requests. The second is to move to Claude Opus 5.6 and run them at standard speed.

Leaving the request unchanged apart from the model ID won't work, because `speed: "fast"` returns an error wherever fast mode is unavailable for Claude Opus 5.6. If you pick standard speed on the Messages API, remove the `speed` parameter, along with the `fast-mode-2026-02-01` beta header if your code sends it.